# Decision guide: organization-wide JSON or a group's policy for Claude Code hooks

The Enterprise Admin Console can deliver `hooks` and `statusLine` to Claude Code in the terminal (version 2.1.336 or later) for an organization that manages Claude Code there. The scope matters, because both settings execute commands on developers' computers and arrive as managed settings, which Claude Code applies with no request for the developer's consent.

| Scope | Where the JSON is |
|---|---|
| Everyone | **Organization settings > Products > Claude Code** |
| One group | **Organization settings > People > Permission policies**, in the **Claude Code** section of the group's policy |

In either place, **Save changes** stores the edit.

**Are the hooks new?** Start with one group's policy if your organization has a parent organization. A `PreToolUse` hook is one that runs before a tool call. When such a hook contains a value that Claude Code can't read, none of your hooks load. Each affected developer gets a settings error every time Claude Code starts and is able to carry on with no hooks from you.

**Does the program sit at different paths on different systems?** The organization-wide JSON makes no distinction: a hook there applies to macOS, Linux, and Windows. When the path depends on the operating system and your organization has a parent organization, place the hook in the policy of a group in which every developer uses that system.

**Is the path the same everywhere, and has the hook been tried?** The organization-wide JSON then covers all three systems with one entry.